# Briefing: OCR fallback and license notes in Anthropic's PDF skill reference

**The document.** `skills/pdf/REFERENCE.md` belongs to the PDF skill in Anthropic's anthropics/skills GitHub repository. It holds advanced features, detailed examples and additional libraries that the main skill instructions do not cover. Near its end, under "Troubleshooting Common Issues", it treats encrypted PDFs, corrupted PDFs and text extraction issues, and the last of these concerns scanned documents.

**Scanned PDFs.** The reference's fallback for scans is OCR, short for optical character recognition, which recovers text from an image of a page. Two Python packages share the work. From pdf2image, `convert_from_path(pdf_path)` produces images of the pages. A loop then calls `pytesseract.image_to_string(image)` on every image and appends the output to a running string, which the function returns.

```python
# Fallback to OCR for scanned PDFs
import pytesseract
from pdf2image import convert_from_path

def extract_text_with_ocr(pdf_path):
    images = convert_from_path(pdf_path)
    text = ""
    for i, image in enumerate(images):
        text += pytesseract.image_to_string(image)
    return text
```

A caller of `extract_text_with_ocr` passes one argument, the path to the PDF, and receives the concatenated text of all the page images.

**License notes.** A "License Information" list follows the troubleshooting recipes. It has eight entries, and neither pytesseract nor pdf2image is among them. Its final two entries are pdf-lib and pdfjs-dist. According to the list, pdf-lib, which the reference describes as a JavaScript library for creating and modifying PDF documents, is under the MIT License. For pdfjs-dist, the list gives the Apache License.